The official MCP Registry, the preview registry of Model Context Protocol (MCP) servers at `registry.modelcontextprotocol.io`, does not make guarantees about moderation. Consumers of its data should assume minimal-to-no moderation. The registry may hold content that its moderation policy says should be removed but that has not been removed yet, and anyone who scrapes data from the registry should treat that data accordingly.